Pattern 2 of the Zoom plugin's guide "Retrieve Meeting Details and Subscribe to Events" is server-side WebSockets, abbreviated WS in the guide. The skill chain is `zoom-rest-api` → `zoom-websockets`, both part of this partner-built plugin for Claude. According to the guide, the pattern is meant for low-latency events and for cases where no endpoint is to be exposed.